**Same payload, two models, only one errors. What's going on?**

*I'm experienced with the Claude API, but this one stumped me. We're on an API version from before `2026-10-21`, sending a custom `top_k`. Pointing the request at a Claude 4.7 model gives a 400.*

On API versions earlier than `2026-10-21`, the 400 for `temperature`, `top_p` and `top_k` depends on two things happening together. The value has to be non-default, and the request has to target a Claude 4.7 or later model or Claude Mythos Preview. Your custom `top_k` meets the first condition, and switching to the Claude 4.7 model met the second.

That trigger is narrower than in `2026-10-21`, which removed the three parameters outright. Anthropic recommends leaving them out and guiding Claude through prompting.